**Port 8400 is already taken**

A brewery's developer is adding an agent that reorders ingredients. An older tank-monitoring service on the same machine already occupies port 8400, and he wants to know how to move the new server and which other ports to keep free.

The server of self-hosted Claude Managed Agents accepts API requests on a single address and port. The default is `127.0.0.1:8400`, which only the same machine can reach. The `server.addr` setting changes both the address and the port, so he sets it to a free port.

Two more listeners exist, and each opens only if he turns it on. One is the Prometheus metrics endpoint, by default at `localhost:9464`. The other serves the egress gateway, an optional proxy between sandboxes and the internet, on port 8410 on every interface. The console webpage shares the API's address and port.